On the same morning, a site investigator learns that one participant has a mild headache and another was admitted to hospital overnight. He wants to know which one the trial's sponsor must hear about right away.

Anthropic's clinical-trial-protocol skill writes two tracks into its preliminary protocols. Non-serious adverse events, like the headache, reach the sponsor through scheduled data transmission, typically weekly or monthly, and the sponsor monitors them for trends and signals.

The admission falls under serious adverse event (SAE) reporting, since new or prolonged hospitalization is an SAE criterion unless it is a planned protocol hospitalization, elective procedure or social admission. The site phones or emails the sponsor's safety contact within 24 hours of becoming aware that the event meets SAE criteria. That first report may be preliminary if information is incomplete. The full SAE report form follows within 24-48 hours, and updates continue until resolution.